**Q: Does Get Slack Workspace in the Claude Tag API accept the workspace ID that Slack gave me?**

It takes a different ID: the one that Claude Tag assigns, which begins with `slws_`. Find it with a lookup, by filtering List Slack Workspaces on `slack_workspace_id` with Slack's ID. Then pass the `slws_` value to the retrieve call in the Python SDK:

```python
client = anthropic.Anthropic()

workspace = client.beta.organization.claude_tag.slack_workspaces.retrieve(
    "slws_011CZkZnWa7xPc3uJfZe5LgT"
)

print(workspace.settings.instructions)
```

The result is a workspace object, and its settings, such as `instructions`, are available under `workspace.settings`. A workspace has an `slws_` ID only once it's set up, meaning that Claude Tag holds a settings record for it. The API is in beta and limited to Claude Enterprise organizations.